The Design systems template is a setting under Organization settings > Artifacts that owners control on Claude's Team and Enterprise plans. On Enterprise it starts switched off. If Design system is missing from the places where Claude normally offers it, such as the + menu of the message box, check this setting first. Design systems, which teach Claude a company's colors, type and components, are in beta.